**Pull request description: switch the PHP, Ruby, and Rust callers to the Google-managed offering**

*Summary.* This change moves three small services from Claude Models on Google Cloud (Anthropic managed) to Claude Models on Google Cloud (Google managed). Each SDK has a separate client for each offering, so every service gets a new import and a new client.

| Service | Removed (Anthropic managed) | Added (Google managed) |
| --- | --- | --- |
| PHP | `Anthropic\GoogleCloud\Client` | `Anthropic\Vertex\Client` |
| Ruby | `Anthropic::GoogleCloudClient` | `Anthropic::VertexClient` |
| Rust | `google_cloud::Client` | `vertex::Client` |

*Left alone.* Messages API calls made through the SDK clients carry over unchanged. The exceptions are older model IDs and unsupported features, both covered below.

*Model ID edit.* The Ruby service calls Claude Haiku 4.5. For models earlier than Claude 4.6, the Google-managed ID puts `@` where the hyphen stood before the snapshot date, so `claude-haiku-4-5-20251001` is now `claude-haiku-4-5@20251001`.

*Feature check.* We searched all three repositories for features that the Google-managed offering lacks. On the agent side, those are Claude Managed Agents, Agent Skills, the MCP connector, and programmatic tool calling. Among server-side tools, they are code execution, web fetch, and advisor. None of these appeared.

*One real rewrite.* The PHP service set the `fallbacks` parameter. That server-side fallback mechanism isn't supported on the Google-managed offering, so the service now follows the client-side fallback pattern.

*Follow-up.* Our cURL smoke test is outside this pull request. Unlike the SDK calls, it can't be reused as written, because a cURL request to the Google-managed offering needs a different URL, different headers, and a different body.